**Before and After: AIG Assist in Underwriting and Claims**

The insurer AIG uses Claude in two tools. Underwriting by AIG Assist, which AIG began building with the Claude 2.0 model, supports the review of submissions, meaning requests for coverage. Claims by AIG Assist extends Claude to the company's claims organization. Anthropic's case study of AIG reports these changes:

| Task | Before | After | Condition |
|---|---|---|---|
| Starting a risk review | Underwriters spent weeks gathering data before starting a risk summary | Each review can begin with a curated risk summary and full audit trail generated by Claude | With Underwriting by AIG Assist |
| Responding to a client after a claim is filed | Days | Hours | Early pilots |
| Coverage reviews | Hours | Minutes | Early pilots |

Two further underwriting results apply where Underwriting by AIG Assist was deployed. Submission review time fell by more than 90%, and the tool enabled review of 100% of applicable submissions.

The two tools were at different stages when these results were reported. The underwriting figures describe deployment in lines of business, while the claims figures come from early pilots.

Eric Andersen, AIG's President and CEO, stated the standard that the company applies to AI work with partners like Anthropic: "it has to create value for clients and colleagues." He said every workflow should help colleagues work faster, smarter and more consistently while improving the experience and outcomes for clients. Among the results he named were sharper underwriting, more responsive claims service and faster turnaround times.